Only two beta headers are options for redeeming a refusal's credit token on Claude Models on Google Cloud (Google managed), Amazon Bedrock or Amazon Bedrock (bedrock-runtime). Both begin with `fallback-credit`: the newer `fallback-credit-2026-07-01` and the older `fallback-credit-2026-06-01`. Code for these platforms shouldn't count on `server-side-fallback-2026-07-01` or `server-side-fallback-2026-06-01`, since those two aren't listed there. Either accepted header gives access to the Messages API beta that makes a retry on another Claude model cheaper, which is named fallback credit.